**How do I mark that a bore is simple in shape but has to be reamed because of its tolerance? And can I leave tolerance empty on other features?**

In the geometry estimate contract of the claude-for-manufacturing plugin, set that feature's `tolerance_driver` to true. The required boolean is true where the tolerance, not the geometry, decides the process. A reamed bore, a KC (key characteristic) and a flatness callout are the contract's examples.

Leaving `tolerance` null is allowed only where the drawing gives none and no general note applies. A feature in that position is then listed on `unreadables`, the estimate's list of what could not be read, where, and why it matters.